Sofia manages partnerships for an events company. She has the name of someone at a business that visited her site, and she wants her first message to reflect what that business has been doing, not read like a template.

The Leadfeeder plugin for Claude includes `outreach-companion`, or Outreach Companion, a skill meant for when a user wants to prepare a personalised message. It pulls visit context and recent signals for a named contact or company and returns structured talking points for outreach. Either kind of name works, so Sofia can give the person or just the business. With the plugin installed and her own Leadfeeder account signed in, she tells Claude whom she is contacting and asks for help with personalised outreach, and Claude picks this skill.